When Cowork's agent tools need to reach a host that is available only over IPv6, the workspace VM needs an IPv6 address and route of its own, and the traffic relies on the device's IPv6 connectivity. On third-party (3P) Claude Desktop deployments for macOS and Windows, v1.52386.0 (2026-09-10) made this possible with `coworkVmIpv6Enabled`, which stays off unless turned on. Enabling it does not widen the permitted hostnames, which remain governed by `coworkEgressAllowedHosts`.